Priya writes plugins for Claude Code and wants to know at which moments the built-in support for `AGENTS.md` steps in, so she can tell where her own code might meet it. That support is the agents-md mod. A mod is a Claude Code plugin whose behaviour lives in a hooks module, with functions that hook the engine's events.

The agents-md mod hooks four events. On `session.start` it passes the start through and sends a usage row. On `prompt.context` it changes the list of instruction files the engine renders, adding `AGENTS.md` files or dropping some kinds of file, depending on the mode. On `agent.spawn` with `fork: true` it copies a parent's already delivered nested files to a fork. On `tool.call` for `Read` it attaches the `AGENTS.md` files of subdirectories. The module is `hooks/register.ts` in `mods/agents-md` of the anthropics/claude-code repository.